The k12-lesson-differentiation skill, in Anthropic's anthropics/k12-teacher-skills repository, has Claude ask what's next in plain chat after presenting the quick draft. Its wording is: "Want anything different? Tell me here — or tell me to go ahead and I'll create the materials (teacher plan and the three tier documents, as editable, printable documents)." The stated reason is that a typed reply can carry the changes themselves, which a picked option cannot. Change requests are applied to the draft in chat, and the draft is presented again.